The setup wizard in a pet insurance firm's internal portal tests a pasted credential and prints whatever comes back. For one business unit it prints:

```text
The Compliance API is on for this organization and off for its parent organization, and this key is not restricted to this organization. Create a new key restricted to this organization.
```

The developer wants the wizard to show a concrete next step. This response is a 400 from Claude Platform's Compliance API, with `error.details.error_code` set to `api_key_not_restricted_to_organization`. It affects a linked Claude Console organization with Enterprise Frontier Safeguards whose key was created before the API turned on for that organization alone.

The wizard should give two instructions: create a new Console Admin API key inside that same linked organization, then resend the request with it. The new key is restricted to that organization, which is what the old one lacked.